**Q: A customer sent a drawing that's just an image, with no dimensions in text. How does claude-for-manufacturing get the tolerances?**

It extracts what is visible and marks the line for human review. The intake form contract in Anthropic's claude-for-manufacturing plugin is explicit: "Never infer a tolerance from a drawing." Each entry in a line's `specs` list must carry a `source_ref`, saying where the value came from, and a `reading_basis`, saying how it was read. An entry lacking either one is not permitted. A valid entry looks like this:

```yaml
- { characteristic: "flange thickness", nominal: "0.250 in", tolerance: "±0.005 in", reading_basis: general_note, source_ref: "4471-B-drawing.pdf:p2, view B, zone B2; general note 1" }
```